**Own pipeline or plan review: two routes to Claude's Slack settings**

A platform group with a home-grown deployment pipeline should keep Claude's Slack settings in version control and sync them by calling the Claude Tag API directly. A group that manages its systems from Terraform files, and wants a plan to inspect before anything changes, has a better match in Anthropic's Terraform provider, where Slack changes for Claude are reviewed like infrastructure. Both routes rest on the Claude Tag API, a beta limited to Claude Enterprise organizations.